Two different WARNING badges can appear beside a version in a hillclimb `report.html`. One reads "WARNING N not scored" and refers to attempts that stay out of every mean. The other is a WARNING badge paired with a tooltip. Each traces back to its own optional field on the `Variant`, the hillclimb/v2 `state.json` object for that version: `errors` for the not-scored badge, and `suspicious` for the tooltip badge.

```ts
suspicious?: { note: string }
```